The basic prompt in the Claude Cookbook guide "Text to SQL with Claude" (September 23, 2024) holds only instructions, the database schema and the user's query, with no worked examples. In the guide, which sets its model to `claude-sonnet-5-5`, that prompt was enough to get a join across the `employees` and `departments` tables. Given "What are the names of all employees in the Engineering department?", Claude wrote:

```sql
SELECT e.name
FROM employees e
JOIN departments d ON e.department_id = d.id
WHERE d.name = 'Engineering';
```